**Our Conditional Access policy checks the device. Can Claude Desktop on 3P sign in to Entra in a way that passes it, or are we stuck with a browser or device code?**

You have another option. Claude Desktop on 3P can hand a Microsoft Entra ID sign-in to the identity broker built into the operating system, in place of a browser or device-code flow. The broker is the native Microsoft sign-in component of Windows or macOS, and signing in through it is what allows Claude Desktop on 3P to satisfy device-based Conditional Access policies. You turn it on per feature. It covers Microsoft Foundry, LLM gateway single sign-on, Workforce Identity for Google Cloud's Agent Platform, Amazon Bedrock identity provider sign-in through a proxy, and managed MCP servers. Linux has no such broker.